A freelance illustrator who also holds a part-time salaried job wants a rough idea of what she will owe this year, both to the federal government and to her state, before she sets money aside. She already uses Claude and wonders whether an add-on can work out the numbers.

The Claude marketplace lists a plugin for this purpose called Aiwyn Tax. It estimates a user's federal and state taxes, and the calculation comes from Aiwyn's own tax engine. Both levels of tax are covered, which matches her question. If she remembers a product named Column Tax, it is the same one: the listing reads "Aiwyn Tax (formerly Column Tax)". To start, she opens the Aiwyn Tax listing in the Claude marketplace and selects "Add to Claude". The listing describes the result as an estimate.